# The memory object in the Claude API on Amazon Bedrock

A memory is a text document that sits at a path inside a memory store. In the beta Claude API on Amazon Bedrock, its type is `BetaManagedAgentsMemory`, and the Retrieve a Memory endpoint returns one such object.

## Identity and location

Two fields describe which document this is and where it lives. The `path` gives its location in the store, and the `id` identifies it. A path can change, but the ID stays the same when it does. Retrieving, updating and deleting a memory all work by passing the ID, so an application that saved the ID can still reach the document after it has moved to another path.

## Text and fingerprint

The text itself is in `content`. That field is `null` whenever the response uses `view=basic`, a setting of the `view` query parameter that leaves the text out. Two companion fields have no such gap: `content_size_bytes` and `content_sha256` are always set. Comparing them with values recorded earlier reveals whether a memory has changed, and the comparison does not require downloading the content.

## The full shape

An example 200 response, with placeholder values, has ten fields:

```json
{
  "id": "id",
  "content_sha256": "content_sha256",
  "content_size_bytes": 0,
  "created_at": "2019-12-27T18:11:19.117Z",
  "memory_store_id": "memory_store_id",
  "memory_version_id": "memory_version_id",
  "path": "path",
  "type": "memory",
  "updated_at": "2019-12-27T18:11:19.117Z",
  "content": "content"
}
```

Besides the fields covered above, the object carries `memory_store_id`, `memory_version_id`, the timestamps `created_at` and `updated_at`, and `type`, whose value is `"memory"`.